**An agent that must revise a mounted document**

When a Managed Agents agent is asked to produce an edited version of an uploaded file, it can't change the original in place. Files API uploads mounted as session resources are read-only in the sandbox, where they appear under `/mnt/session/uploads`. For the developer to download the revised copy through the Files API, the agent writes it to `/mnt/session/outputs/`.